"I switched on phone alerts yesterday and got nothing," says Jonas, a QA engineer, though Claude clearly asked him two questions overnight and one more while he sat watching his screen.

Jonas uses Projects in Claude Code (public beta on Pro, Max, Ultra, Team, and Enterprise plans), where each task runs as a thread that can ask him questions. When the Claude mobile app doesn't deliver these notifications, there are three things to try:

1. Turn the **Projects** setting under **Settings > Notifications** in the mobile app off and on again.
2. At claude.ai/code, open the project's **Project settings > Notifications** and set **Phone and web** to **Only when I'm needed**.
3. Switch to another browser tab or app on the computer.

The third step may explain the question he watched arrive: the phone might not be notified while he is using the project on his computer.